JSON schema definitions used with Claude API structured outputs or with `strict: true` tools must not contain protected health information (PHI). The restriction applies to four schema elements: property names, `enum` values, `const` values, and `pattern` regular expressions. Schemas are compiled into grammars and cached separately, without the PHI protections given to prompts and responses. Under HIPAA readiness, patient-specific information should appear only in message content, where HIPAA safeguards protect it.